The Equity Raise Tie-Out and the Year 0 Equity Tie-Out are the two equity checks in the 3-statement-model skill's formula reference in anthropics/financial-services. The first matches the change in Common Stock/APIC (additional paid-in capital) on the balance sheet (BS) against Equity Issuance in cash from financing (CFF). The second matches equity raised in Year 0 against beginning equity in Year 1.

```
Equity Raise Tie-Out:   = ΔCommon Stock/APIC (BS) - Equity Issuance (CFF)  (must = 0)
Year 0 Equity Tie-Out:  = Equity Raised (Year 0) - Beginning Equity (Year 1)  (must = 0)
```